**`parent_thread_id` on a session thread (Amazon Bedrock)**

`parent_thread_id` is a field of the session thread object in the beta Claude Managed Agents API on Amazon Bedrock. Its type is string or null. When it holds a string, the value identifies the parent thread that spawned this thread. For the primary thread, of which each session has one, the field is null:

```json
{
  "id": "sthr_011CZkZVWa6oJjw1rgXZpnBt",
  "parent_thread_id": null
}
```